**Quickest way to kill all Claude Code attribution? Commits, PRs, everything.**

Set the `attribution` key to `false` in any settings file:

```json
{
  "attribution": false
}
```

That single value turns off three things Claude Code adds: the commit trailer, the pull request text, and the session link.

Check your version first, because `false` requires Claude Code v2.1.281 or later. An earlier version rejects the value and skips the entire user, project, or local settings file that contains it, so the other settings in that file are skipped along with it. If older versions read the same file, use the object form instead, with `commit` and `pr` as empty strings and `sessionUrl` as `false`.